Background commands in an unattended Claude Code session get 30 minutes by default. From v2.1.336 onward you can give them longer while leaving foreground timeouts as they are, up to the background maximum (2 hours unless changed). Any value over `1800000` milliseconds in `BASH_DEFAULT_BACKGROUND_TIMEOUT_MS` does this, except in a `-p` run with the prompt passed as text, where the variable has no effect. One hour looks like this:

```json
{
  "env": {
    "BASH_DEFAULT_BACKGROUND_TIMEOUT_MS": "3600000"
  }
}
```